Anthropic's Societal Impacts team researched how much developers rely on AI and how much they can hand over to it. The research found that developers used AI in roughly 60% of their work, yet reported being able to "fully delegate" only 0-20% of tasks. Anthropic cited these figures on January 21, 2026, in its article "Eight trends defining how software gets built in 2026."